The close-management skill in Anthropic's finance plugin pairs common month-end close bottlenecks with a root cause and a solution. For late accounts payable (AP) accruals, which cover goods or services received but not invoiced, the skill gives the cause as waiting for department spend confirmation, and the solution as continuous accrual estimation plus cut-off deadlines. For intercompany delays, it gives the cause as waiting for counterparty confirmation, and the solution as automating intercompany matching and setting stricter deadlines.